Important context can sit in an old tool result, and tool result clearing on the Claude API removes old results first. Unless told otherwise, the `clear_tool_uses_20250919` strategy (beta header `context-management-2025-06-27`) exempts no tool by name. To guarantee that a particular tool's uses and results are never cleared, at the cost of the context space they keep taking up, put that tool's name in the `exclude_tools` list of the edit.